**My hand-made tunnel server certificate is nearly expired. Do I generate a new CA and upload it to the Console again?**

Keep the CA you have. Without programmatic access, a Claude Platform MCP tunnel (research preview) on Docker Compose is renewed by signing a new server certificate with the existing CA and replacing `data/tls.crt`. The CA registered in the Claude Console stays unchanged. Run these commands from `mcp-tunnel/`, setting `TUNNEL_DOMAIN` first in a fresh shell:

```bash
export TUNNEL_DOMAIN=YOUR_TUNNEL_DOMAIN_HERE
openssl req -new -key data/tls.key -out /tmp/server.csr \
  -subj "/CN=${TUNNEL_DOMAIN}"
openssl x509 -req -in /tmp/server.csr \
  -CA data/ca.crt -CAkey data/ca.key -CAcreateserial \
  -out data/tls.crt -days 90 \
  -extfile data/tls.ext
```

`data/tls.ext` is the extension file written at install. The proxy reloads the new certificate without a restart.